**Design note: what a Google Workspace email mismatch leaves behind in a Claude organization**

On Claude Enterprise plans and Console organizations that use SCIM provisioning, Google Workspace can provision a seat under one email while single sign-on (SSO) sends another. Correcting the mapping and completing a full sync may leave two kinds of stray account.

**Rogue free accounts.** Whether these exist depends on one setting. When Claude cannot match an SSO login to a provisioned account and organization creation is restricted, the person sees "Account creation is blocked" and goes no further. When it is unrestricted, the person bypasses the organization and creates or lands on a free personal account. Claude's Support team removes such accounts on request. To prevent new ones, enable "Restrict organization creation" in the organization's Identity and access settings. This is the recommended configuration: people who aren't yet provisioned get a clear error instead of an accidental free account.

**Ghost accounts.** These are the accounts originally provisioned with the incorrect email. They may remain in the organization and occupy seats. If they hold every contracted seat, new logins fail with an out-of-seats error. Support deprovisions them, which frees the seats, and people with the corrected email may then need to be re-invited or re-provisioned.

**The Support request.** Include the organization's domain, the affected person's email and screenshots of the attribute mappings. Besides cleanup of ghost accounts and rogue free organizations, Support is the right contact in three further cases: SCIM and SSO attributes look identical but people still cannot access their seats, an admin needs to confirm the email Claude recorded during SCIM provisioning, or out-of-seats errors occur although contracted seats are available.